**How do I bring back prompts for read-only tools on just one connector, and will it affect scheduled tasks?**

In Claude Desktop on 3P, where 20.3155.0 and later run some read-only MCP tools unprompted in the Claude tab, edit that server's `managedMcpServers` entry before devices update. Set a single tool to `"ask"` in `toolPolicy`, or use `"*"` for all of the server's tools:

```json
"toolPolicy": {
  "outlook_email_search": "ask"
}
```

Claude then asks before the call, in Auto mode as well. Scheduled tasks are affected: users can't approve the tool for later runs, so every run that calls it waits for the user.